**A noticeable slice of our Claude API responses come back with `stop_reason: "refusal"`. Does that belong in the cost breakdown, or only in quality metrics?**

Put it in the cost breakdown too. Some refusals are billed, so a response that ends this way can still cost money:

```json
{ "stop_reason": "refusal" }
```

When a meaningful share of your responses end with that stop reason, size the spend as its own line item in the cost profile. Token counts alone will not reveal it, so look at `stop_reason` on the responses to find how large the share is. The word "some" matters here: assume neither that every refusal is charged nor that every refusal is free, and check current documentation on the `refusal` stop reason for the billing details.